**Signing in again may retire the first set of tokens**

Someone logs in to an app at the office and again at home, both times through the beta sign-in with Claude feature. The office refresh token can stop working as soon as the second login's code is exchanged, and the office access token within a few minutes. Being on a separate device offers no exemption. The rule takes hold when each of the two sign-ins has only sign-in scopes and includes `offline_access`.